On Microsoft Foundry, Amazon Bedrock, or Google Cloud's Agent Platform, a Claude Code session may end up on a replacement model that the organization's prefix-matched `availableModels` allowlist doesn't include. The availability fallback on those three providers is able to pick from outside such a list. Administrators who want the replacement confined to allowed models add `enforceAvailableModels` to managed settings alongside the allowlist.